Kenji, an IT administrator, writes a short internal note for every add-on that his colleagues use with Claude. For a stock data plugin that the research desk has requested, he needs two details: which address it connects to and what parts come bundled with it.

The "What's included" list on the Claude marketplace page for the ORTEX plugin gives both. The plugin contains three components:

- Ortex, a connector that connects to `mcp.ortex.com`.
- `get-started`, a skill that introduces the ORTEX plugin.
- `ortex-short-analysis`, a skill that holds a methodology for reading short interest, short-squeeze risk, cost-to-borrow and securities-lending signals using ORTEX data.

Kenji's note can be brief: the ORTEX plugin for Claude has one connector, named Ortex, which points to `mcp.ortex.com`, and two skills, one for orientation and one for short-selling analysis.